**Getting more than 25 artifacts from a listing**

A listing of published artifacts, the hosted pages made with the TypeScript Agent SDK's `Artifact` tool, stops at 25 entries unless a maximum is specified. That maximum can be as low as 1 and as high as 200, though asking for more than 50 works only on Agent SDK v0.3.292 or later. The field that carries it is `limit`, sent with the `"list"` action. Agent SDK sessions do not turn this tool on by default. The input below needs v0.3.292 or later because it exceeds 50:

```json
{ "action": "list", "limit": 200 }
```